**I spotted an openURL command in Zoom's Virtual Agent sample repos, but I have a feeling it's an old mechanism. Am I reading that correctly?**

You are. It is a legacy command contract, with this shape:

```json
{"cmd":"openURL","value":"..."}
```

The samples validation in the virtual-agent skill of the partner-built Zoom plugin for Claude raises this as a caveat: Zoom's sample repositories, zoom/virtual-assistant-android-sample and zoom/virtual-assistant-iOS-sample, still document the contract while also marking it deprecated. Its presence in the samples therefore doesn't make it current. The latest commits observed during validation, both from 2024-10-16, touch the same topic: Android's `faab2b6` references the `OpenUrl` deprecation, and iOS's `dd31e95` references a URL opening method update.